**What should the instructions in a Claude brand project say?**

*I've uploaded our files to a Claude project. What do I write in the instructions box?*

Project instructions apply to each chat started there, so use them to set rules on wording, sources and release. Adapt this example to your team:

```
Treat the brand guidelines as rules and use approved lines word for word. Take quotes, figures, and customer names only from the files in this project, and tell me when they don't have what a piece needs.

Anything in a file marked DRAFT or EMBARGOED stays out of copy until I say it is public. Do not post or send anything.
```

This asks Claude to flag gaps in the files, hold back unreleased material, and leave posting and sending to you.